Losing changes get no label at all in the repository of a translation tool for restaurant menus. Its developer reserves the word "measured" for the speed-ups that shipped, so teammates keep asking whether the rejected ones were ever tested.

A measured latency search for a Claude API workload, in which many changes are compared on an eval, uses the tag differently. *Measured* records that a change has met the eval, and says nothing about whether it won. Suppose one change was kept, a second was dropped, and a third ended as "can't tell". If all three ran against the eval, all three diffs are tagged *measured*, and the Status column of the options table carries the verdict. Until a change with one of those statuses has met the eval, its tag is *quality not checked*. Untried changes are tagged *proposed*.